Results without transcripts are what an organization gets from certain features that Anthropic operates on its behalf. These features call models themselves, and none of those calls arrives at the AI security server for a verdict. Examples are smart reports, Code Review (research preview), Claude Security scans (beta), and Claude Approvals (beta), whose own model calls fall outside what Inference hooks govern in Claude Enterprise.